**My research assistant app needs to show readers which document backs up a claim. What's the Claude API feature for that called?**

The feature is called citations. Anthropic launched the citations capability in the Claude API on January 23, 2025, allowing Claude to provide source attribution for information, which means linking what it says to where that information came from.

Search for "citations" when you look for setup details, since that is the feature's name. A related change shipped on the same day: the Messages API added support for plain text documents and custom content documents. Tutorials written before January 23, 2025, predate both releases and won't cover them.